Seeing who is present, finding a contact, going back over a call recording or its AI notes, reading voicemail and message details, searching text conversations and catching up on missed calls can all be done in Claude without switching between tools. That is the claim made on the Claude marketplace for the plugin called RingCentral Phone, which works with a user's RingCentral communications.